A brand protection manager at a shoe company has found a copycat seller and wants a demand letter that leaves nothing out. The cease-desist skill in the ip-legal plugin, part of Anthropic's claude-for-legal GitHub repository, gives that letter a fixed shape. She runs:

```
/ip-legal:cease-desist --send
```

The skill tells Claude to draft the cease-and-desist letter in 13 parts, in this order:

1. Sender/letterhead and date
2. Recipient block
3. Re: line
4. Opening
5. The right
6. The infringing conduct
7. The legal basis
8. The demand
9. The deadline
10. Consequences of non-compliance
11. Preservation demand
12. Reservation of rights
13. Signature block

Drafting is Step 6 of send mode. It follows the required diligence on the counterparty, and the result is a draft for attorney review, not a letter ready to send.